Henrik, a retired ship's engineer writing a memoir with Claude, has been asked to prove who he is. In his desk drawer are a national identity card with a crack across the photo, a passport that ran out last year, and a current driver's license in good shape.

For identity verification on Claude, the driver's license is the one to use. Original, physical government-issued photo IDs from most countries are acceptable, and common examples are a passport, a driver's license or state/provincial ID card, and a national identity card. All three of Henrik's documents are accepted types, but the document's condition counts too. It has to be issued by a government, clearly legible, undamaged, not expired, and carry a photo of him. The crack rules out the identity card, and the expiry date rules out the passport.